Reading an inbox, drafting replies, making bookings and running routines while a person is away are jobs that Anthropic's proactive agent can take on. The agent keeps running after the app has been closed. It works from a computer in the cloud, and it uses the person's own machine only when given permission. Its reach covers whichever apps and services the person has connected to Claude. Anthropic calls this agent Claude Duet.